**Q: How is Ship Your First Managed Agent structured?**

Anthropic's workshop has four parts, all on Claude Managed Agents, and each adds one capability to an on-call dashboard where three alerts ("pages") are open.

1. **One agent** with a runbook skill and custom tools. It finds the root cause of one page.
2. **Multiagent**: an incident commander plus an investigator per page. You see three threads working in parallel.
3. **Memory stores**: team history and the agent's own notebook. The agent recognises patterns and follows team conventions.
4. **File output**: a postmortem PDF, which shows up as a download button in the dashboard.